**Q: I've read that the Claude Code Base Action can run without a static key or token by using GitHub's OIDC token, as long as the job gets an extra permission. Do I have that right?**

You do. The method is called Workload Identity Federation, and the Claude Code Base Action (`anthropics/claude-code-base-action`) supports it instead of a static API key or OAuth token. The action fetches the workflow's GitHub OIDC token, and the Claude Code CLI then exchanges that token for a short-lived access token. The extra permission is `id-token: write`, which the job requires:

```yaml
permissions:
  contents: read
  id-token: write
```

Do not also set `anthropic_api_key` or `claude_code_oauth_token`, because a static credential takes precedence and federation will not be used.